**Q: Our organization is set up for zero data retention. I assumed that covers every Claude model, so can we just switch to Claude Opus 5.6? What about Claude Sonnet 5.6?**

That assumption doesn't hold for Claude Opus 5.6. The model requires 30-day data retention, and the one exception is an organization that Anthropic has authorized to use Claude Opus 5.6 with zero data retention. Confirm that you have that authorization before moving traffic to it.

Claude Sonnet 5.6 is different on this point. It picks up the other changes that came with Claude Opus 5.6, such as the `schema_enforcement_failed` stop for structured outputs and the history-editing check enforced for every account, but data retention is not required for Claude Sonnet 5.6.